**Q: What sits in the later stages of the task ordering in Anthropic's close-management skill, and what holds up the tax provision?**

The tax provision needs pre-tax income finalized. The close-management skill, from the finance plugin in Anthropic's knowledge-work-plugins repository, has a dependency map of five levels for month-end close tasks, each depending on completion of the one before.

- **Level 3** holds all balance sheet reconciliations (need all journal entries posted), intercompany reconciliation (needs both sides posted), adjusting entries from reconciliations, and the preliminary trial balance.
- **Level 4** holds the tax provision, equity roll-forward, consolidation and eliminations, draft financial statements, and preliminary flux (variance) analysis.
- **Level 5** holds management review, final adjustments, hard close/period lock, the financial reporting package, and forecast updates.